`jwks` is an optional attribute of the `anthropic_federation_issuer` resource in the Anthropic Terraform provider. It sets how the issuer's signing keys are obtained, and OIDC discovery is the default. Three nested options exist, all optional. `discovery` holds the settings for OIDC discovery, `explicit_url` takes a `url` naming the JWKS endpoint, and `inline` takes `keys`, a string containing inline JWK objects.